**File verdict timeout (ms)** and **Largest file size (MB)** are values for the beta file checks in Inference hooks, a Claude Enterprise feature. Both sit under **Check files** and can be set while that switch is off. The timeout accepts 1 to 10,000ms and defaults to 10,000ms. It covers the entire exchange with the AI security server, including sending the file frame, and a slower verdict counts as an unreachable server. The size takes whole numbers from 1 to 30, defaults to 30, and counts 1 MB as 1,048,576 bytes.